Samuel automates chores for a university research lab. After Claude Code finishes in his GitHub workflow, he wants later steps to know whether the run worked, where its log is, and how to pick the conversation up again.

The Claude Code Base Action (`anthropics/claude-code-base-action`) provides four outputs:

- `conclusion` gives the execution status of Claude Code, either 'success' or 'failure'.
- `execution_file` gives the path to the JSON file that contains the Claude Code execution log.
- `structured_output` is a JSON string of structured output fields, for runs where `--json-schema` is provided in `claude_args`, the input that passes arguments to the Claude CLI.
- `session_id` is the Claude Code session ID, which can be used with `--resume` to continue the conversation.

Samuel's three questions map to `conclusion`, `execution_file` and `session_id`.